**Q: Our model router assumes that every Claude model can be made to call a tool. Which ones need an exception?**

That assumption fails for eight models. In the Claude Messages API, a forced call means `tool_choice` of type `any` (call one of the provided tools) or `tool` (call a named tool). These models don't accept forced calls and return a 400 error for either type:

- Claude Fable 5.2 and Claude Fable 5.1
- Claude Mythos 5.2 and Claude Mythos 5.1
- Claude Opus 5.6 and Claude Opus 5.5
- Claude Sonnet 5.6 and Claude Sonnet 5.5

When routing to any of them, keep `tool_choice` at `auto` and state in the prompt when to use the tool. Claude Haiku 5.5 does accept forced calls, though manual extended thinking rules out forcing on every model.